Teams that want long-lived access to Claude in Amazon Bedrock with the strongest security can have Bedrock itself assume a role whenever a developer calls the API. For that to work, an AWS administrator first creates the role, then grants `iam:PassRole` on its ARN to the developers. This path relies on AWS-managed keys, is the recommended one of the three supported authentication paths, and is called the Bedrock service role.